Keeping scenario logic in one place makes a discounted cash flow model easier to audit and maintain. To achieve that, projection formulas reference a single consolidation column and avoid nested IFs spread across the sheet:

```
Revenue Year 1: =D29*(1+$E$10)
```

Cell `$E$10` is the consolidation column's Year 1 growth. The column is filled by INDEX or OFFSET, for instance `=INDEX(B10:D10, 1, $B$6)`, which picks from the Bear, Base and Bull values in `B10:D10` according to the 1, 2 or 3 entered in selector cell `$B$6`. This is the case selector implementation prescribed by the `dcf-model` skill in the anthropics/financial-services GitHub repository.